Turning a written brief into a working spreadsheet is one task Anthropic describes for Claude inside Microsoft apps. The user asks for the model behind a brief in Word, and Claude responds by opening Excel, taking the numbers out of that document, and creating real formulas that span multiple tabs. The same tool answers questions about any cell, changes assumptions while leaving formulas unbroken, and constructs new models from nothing. That tool is Claude for Excel, one of four apps in Claude for Microsoft 365.